**Changing the page size when listing external keys**

A Claude API request for an organization's external key configs uses a page size of 20 unless the caller chooses another one. Any size from 1 up to 100 is allowed, so 100 configs is the most that a single page can hold. The setting that controls this on `GET /v1/organizations/external_keys` (List External Keys) is the optional query parameter `limit`.

```
GET /v1/organizations/external_keys?limit=100
```